**Two steps in "Retrying refused batch requests"**

"Retrying refused batch requests" is Claude Platform's example for batch work in which some requests are refused. It has a finding step and a sending step. In the finding step, the developer goes through the results of the first batch and picks out the requests that were refused. In the sending step, those requests go out again as a second batch, addressed to another model. What gets resubmitted is the set of refused requests, and the model differs from the one that refused them.